**Text and toolUse parts in a Claude response (Amazon Bedrock)**

A `toolUse` part is the piece of an assistant message in which Claude on Amazon Bedrock asks your application to run a tool. It holds structured data stating which tool to run and which arguments to pass. It arrives in a multi-part message alongside a Text part, a human-readable explanation such as "I can help you find out the current time. Let me find that information for you". A tool request therefore comes back as a list of content parts, not as text alone.